**Direction of a switch: what it changes**

Direction, in a mid-conversation model switch on the Claude API, determines whether reasoning in earlier `thinking` blocks is used. It does not determine whether the request succeeds, because as of 2026-09-03 every direction returns 200. On an upgrade from Claude Opus 5 to Claude Fable 5.1, the blocks are kept, fed to the model and counted in input tokens. On the opposite downgrade, Claude Fable 5.1 blocks are left out of that call and the dropped tokens are not billed.